For a language-flashcard app, the developer plans a bake-off: keep one inexpensive model writing the cards and try as many stronger models as possible in the planning role. Which writer leaves the most options open?

In the Claude API advisor tool (beta `advisor-tool-2026-03-01`), the writer is the executor (the request's `model`) and the planner is the advisor (the tool's `model`). `claude-haiku-4-5` and `claude-sonnet-4-6` executors accept all 17 models that can act as advisor. They are also the only executors that accept `claude-sonnet-4-6` as advisor, so this entry in the bake-off works with those two alone:

```json
{
  "model": "claude-haiku-4-5",
  "tools": [
    {"type": "advisor_20260301", "name": "advisor", "model": "claude-sonnet-4-6"}
  ]
}
```

One candidate has to be struck from the planner list. `claude-haiku-4-5` is not a valid advisor for any executor, itself included, and an invalid pairing returns `400 invalid_request_error`.